**I keep sending applications to jobs I'm probably not right for. Someone mentioned that the Recruiter BFF plugin for Claude can check a posting first. What would I actually get back?**

According to its listing in the Claude marketplace, Recruiter BFF returns three things when you paste in a job posting, and the purpose is to tell you whether you're a match before you apply. The first is a score from 1 to 5. The second is a check of the posting's key requirements against your resume. The third is a straight answer on what to do: apply or skip.